**Email invitations to Claude artifacts (beta)**

Email invitations let you give specific people access to a Claude artifact. The feature is in beta on Pro, Max, Ultra, Team and Enterprise plans. Each invitation can be accepted by only one person, unlike "Anyone with the link." That person isn't necessarily the one you emailed: anyone who has the link in the invitation email can accept it with their own Claude account, including someone it was forwarded to. If your organization only allows invitations within its parent organization, only people in that parent organization can accept.